A financial modeling assistant shows Claude's reasoning summary in a live pane. On Claude Opus 5.6 the pane sits empty for a while, and the developer's home-made watchdog declares the request frozen because no visible text has arrived.

The pause is expected. On Claude Opus 5.6 and Claude Sonnet 5.6, a Messages API stream with `display` set to `"summarized"` in the `thinking` parameter delivers the summary only after the reasoning ends. The summary travels in `thinking_delta` events, the increments of a thinking block's text, and any such events sent during the pause are empty.

The timing depends on the model, since a summary either streams while Claude thinks or arrives afterward. For these two models, the assistant can show a waiting indicator until the first non-empty `thinking` string appears, and the watchdog should not treat a quiet pane as a failure.